**What errors follow removing a test user from a Linked billing app?**

*I'm writing error handling. How quickly does billing stop, and what comes back?*

Removing a test user ends the connections to your Linked billing app (Claude Platform OAuth, beta) that they approved. New requests that bill those organizations typically stop within about 10 seconds. That figure is typical timing rather than an exact cutoff. Handle two possible errors:

- `user_profile_billing_not_authorized`: the refusal for new requests that bill one of the affected organizations.
- `401 authentication_error`: what a request can get instead when it uses the access token of a connection that has ended.

If either shows up shortly after you edit the **Test users** list in the Claude Console, check whether the removed person approved that connection.